**A nearly correct issuer URL still fails on AWS STS**

Registering an `issuer_url` that differs at all from the AWS account's STS issuer URL breaks Claude API Workload Identity Federation, because the two must match exactly. This `iss` mismatch is the most frequent AWS-side cause of a failed exchange. The workload sees only an opaque `401` `authentication_error` with the text `Authentication failed`. To learn the actual deny reason, open `https://platform.claude.com/keys/workload-identity?tab=history`, the Claude Console's authentication history page.